A consultancy delivers the same warehouse pick-list optimizer to two clients, one on Google Cloud and one on Microsoft Foundry. Claude batches the shelf-location queries in a script and returns a short route. The developer is about to write two separate model test plans.

The batching comes from programmatic tool calling, where Claude's code calls tools inside a code execution container (tool version `code_execution_20260120` or later). On Google Cloud it is listed for Claude Models on Google Cloud (Anthropic managed). On Foundry it is listed for Microsoft Foundry (hosted on Anthropic). She should confirm each client uses that offering.

One model list covers both, because their support through the Messages API is identical: Claude Fable and Claude Mythos 5.2, 5.1, and 5; Claude Opus 5.6, 5.5, 5, 4.8, 4.7, 4.6, and 4.5; Claude Sonnet 5.6, 5.5, 5, and 4.6; and Claude Haiku 5.5.